An invoicing product in Ruby type-checks its code with Sorbet. After updating the `anthropic` gem within the same major version, the developer sees the type checker report differently on some Claude calls and suspects that the release broke its versioning promise.

The Anthropic Ruby SDK follows SemVer (semantic versioning) conventions, and it states how type definitions fit into them. The gem ships `*.rbi` files, the format that Sorbet reads, and `*.rbs` files. Both describe types and play no part at runtime. The package counts improvements to these `*.rbi` and `*.rbs` definitions as non-breaking changes, so they can arrive without a new major version. The invoicing team can rerun its type checker after each gem update and adjust its own annotations where an improved definition calls for it.